One user, two kinds of leftover work, two different durations. After the user lands on an unlisted network, a task Claude was already performing in a chat may run for as long as 24 hours. The user's cloud scheduled tasks, in Claude Code, Cowork, or the unified Claude experience, go on starting runs without any cutoff. From that network the chat can't be opened or controlled, and the scheduled tasks can't be viewed or edited in the Claude apps. Both are limitations of the beta Claude Enterprise IP allowlist.